**Q: A colleague claims a Compliance API scope can list our plugins and connectors. I thought that needed `read:plugins` and `read:connectors`. Who's right?**

Your colleague is. An Enterprise Admin API key with `read:compliance_org_data` can call every `GET` endpoint of the Plugins API and every `GET` endpoint of the Connectors API (the latter in beta). `read:plugins` and `read:connectors` are those APIs' own read scopes, but they aren't the only route. Beyond that, `read:compliance_org_data` reads organization metadata, meaning names, types, roles, and groups, along with effective settings and security posture. One condition applies: it's a Compliance API scope, so it works only while the Compliance API is on.